Four kinds of item need a second look when the Flutter Zoom Video SDK wrapper is upgraded. API enum names and helper method signatures are to be re-validated, while event constants and error handling mappings are to be re-checked. Both instructions come from the upgrade checklist on the Zoom plugin's Version Drift page in anthropics/knowledge-work-plugins, which also warns that the wrapper, the native SDKs and the docs can drift independently.